**Reading a 400 or 503 from a skill version upload**

A failed attempt to create a skill version with the Claude API's `POST /v1/skills/{skill_id}/versions` may be one of the general HTTP errors or one of six coded errors. A 503 can carry `cmek_context_unavailable`. A 400 can carry `storage_quota_exceeded`, `organization_on_hold`, `cmek_key_network_blocked`, `cmek_key_disabled` or `claude_code_key_creator_not_member`. For Create Skill Version, that code is found in the response body at `error.details.error_code`.